**Q: Bank statements via Claude and Taokeh: what happens to the lines?**

They go into a review queue. With the Taokeh connector, which links Claude to one company in the Taokeh accounting software for Malaysian small businesses, bank statement lines land in that queue, and a person confirms each one. Confirmation is per line and is done by a human. Receipts and supplier bills follow a similar pattern: Claude files them as pending drafts that someone in the company approves in Taokeh. The connector's tool list includes `bank_review_queue`, and none of its tools posts to the ledger.